A high school teacher uploaded a lesson-plan workflow to Claude last year, and the curriculum has since changed. She wants it gone rather than sitting switched off in her list. It is a custom skill, meaning one she uploaded herself, and Claude lets her delete it:

1. In the skills list, click the skill to view its details.
2. Disable it with the toggle in the upper right corner.
3. Click the "..." button next to the toggle and select "Delete."
4. Click "Delete" in the confirmation prompt.

Stopping after the second step leaves the skill disabled but still in place. If she deletes it and later changes her mind, she can add the skill again by re-uploading its file.